The head of sales at a software reseller is puzzled. The share of leads that become customers went up overall this quarter, yet the manager of each channel reports that their own share went down. Both can be true. The statistical-analysis skill in Anthropic's Data Analyst plugin describes this as Simpson's Paradox: a trend in aggregated data can reverse when the data is segmented. The skill's example matches his puzzle. Overall conversion goes up while conversion goes down in every segment, because the mix shifted toward a higher-converting segment. If more of the quarter's leads came from the channel that converts best, the total can rise even as each channel slips. The skill tells Claude to always check whether a conclusion holds across key segments, which for the reseller means breaking conversion out by channel.